**The 60-second limit on an upload's second call**

The second call of a file upload is where a remote MCP server checks the file, runs the tool, and returns a result to Claude. Under the experimental File Uploads and Downloads extension (`io.modelcontextprotocol/files`), the server should respond well within 60 seconds. If Claude doesn't receive the response in 60 seconds, it can tell the user that it doesn't know whether the tool ran.